An online tea merchant's only programmer has one afternoon to turn order feedback into labeled records, and she wants a single short Python script that goes from raw comment to result.

Structured outputs on Claude Platform fit, because Claude's response follows a JSON schema sent with the request. The Python SDK pattern has four steps: create the client, describe the fields in a Pydantic class, call `client.messages.parse()`, and read `parsed_output`.

```python
from pydantic import BaseModel

client = Anthropic()


class Classification(BaseModel):
    category: str
    confidence: float
    tags: list[str]
    sentiment: str


feedback_text = "Lovely oolong, but the tin arrived dented."
response = client.messages.parse(
    model="claude-opus-5-6",
    max_tokens=1024,
    output_format=Classification,
    messages=[{"role": "user", "content": f"Classify this feedback: {feedback_text}"}],
)

print(response.parsed_output)
```

The request asks `claude-opus-5-6` for the comment's category, confidence score, tags and sentiment, and the last line prints the classification.